An engineering lead named Rafael has inherited a large billing system. He is tempted to give Claude all of it, ask one big question and forward the answer to management as a plan.

Recommended practice for Claude's GitHub integration, which connects repositories directly to Claude, points to a different approach. Rafael should start small by selecting a limited subset of the codebase, perhaps the invoice module, which helps him get familiar with how Claude interprets and discusses his code. If the first response doesn't fully address his question, he should ask follow-up questions or request clarification. He should also combine the results with human expertise: Claude's insights are a starting point for further investigation and discussion with his team, and Claude's work needs review. For Rafael, that means bringing the findings to his engineers before anything goes to management.